# Troubleshooting Claude Managed Agents sessions

These entries cover Claude Managed Agents sessions driven from the Python SDK through `client.beta.sessions`. A session is one self-contained agent run with its own container and event stream.

## The agent cannot edit a file I mounted

Mounted files land in `/mnt/session/uploads/<mount_path>`, and that location is read-only. Have the agent copy the file into a writable directory first. `/mnt/user` and `/tmp` both work.

## I need a file after the run

Put the destination in the task. Files meant for later retrieval go in `/mnt/session/outputs/`, for example `/mnt/session/outputs/calc.py`.

## My loop stops before the agent has finished

Look for a break on every `session.status_idle` event. Idle only says that the session is waiting for input, and it has two causes: the turn has ended, or a custom tool call needs a response (`requires_action`). The event's `stop_reason.type` tells them apart, and only `end_turn` is the signal to exit:

```python
if (
    ev.type == "session.status_idle"
    and ev.stop_reason
    and ev.stop_reason.type == "end_turn"
):
    break
```

## `archive()` returns a 400 right after the stream ends

This is a race. The stream can deliver `session.status_idle` while the server-side status field on the session record still reads `running` for a brief time, and archiving during that gap returns a 400. Poll `sessions.retrieve` until the field settles, then archive. The Claude Cookbook ships this polling as the helper `wait_for_idle_status` in its `utilities.py`:

```python
from utilities import wait_for_idle_status

wait_for_idle_status(client, session.id)
client.beta.sessions.archive(session.id)
```

Any code that archives immediately after streaming needs this wait, even when its loop exited correctly on `end_turn`.